Links is the last of the five fields in a paging-log entry of Anthropic's On-Call Kit (anthropics/oncall-kit), following Values, Clause, Ambiguity and Ladder. Each entry documents one page or no-page decision, and this field points to three related items: the alert, the thread and the incident record. In the template it appears as:

```
- Links: {{alert, thread, incident record}}
```